**`default_source_urls` in `ccr_agent_updated`**

`default_source_urls` is an optional array of strings on the Compliance API activity `ccr_agent_updated`, which records configuration updates to a Claude Code agent. It holds the agent's default repository URLs as they stand after the update. Each URL is reduced to scheme, host and path, so credentials and query parameters are never included. The array is populated only when the update changed the repositories, in which case "default_source_urls" appears in `updated_fields`. It contains at most 100 entries, and the boolean `default_source_urls_truncated` indicates when more were granted.